An administrator at a law firm set company-wide tool permissions for plugin servers in Claude Desktop 3P. A paralegal belongs to the litigation and research groups and receives plugin sources from both. Litigation has its own tool permissions, research has none, and the administrator wants to know whether the company-wide rules still reach her.

They do, in part. In the Enterprise Admin Console, tool permissions are the **Organization plugin settings**, and per-group settings are permission policies. When a user gets marketplaces from several policies and one of those policies doesn't set **Organization plugin settings**, the organization-wide permissions apply as well. They cover only servers for which none of the user's policies sets permissions.

For a server that the litigation policy configures, the paralegal gets litigation's permissions. For a server that none of her policies configures, she gets the organization-wide permissions.